Midway through upgrading a warehouse label generator, a coding assistant stops and reports a conflict. It is moving the Anthropic Python SDK from 0.x to 1.x, and the steps bundled with its claude-api skill say one thing while the guide on GitHub says another. The developer has to decide which to follow.

The repository guide wins. The claude-api skill bundles a file at `{lang}/claude-api/sdk-upgrade.md`, where `{lang}` stands for the SDK language. That file is the executable form of a major-version upgrade guide. The authoritative change list, however, is the guide kept in the SDK's own repository.

For Python 0.x to 1.x, that guide is `https://github.com/anthropics/anthropic-sdk-python/blob/main/MIGRATION.md`. The developer tells the assistant to apply the repository guide's version of the disputed step and to keep using the bundled file where the two agree.